# Questions and answers about deleting a Claude account

**Can I get my Claude account back if I change my mind?**
No. A deleted account can't be recovered. Deletion is permanent, and it ends your access to conversations, projects, account information and any other data saved in the account.

**Where is the delete option on the website?**
It is under Settings > Account at claude.ai. You can navigate there directly, or click your initials or name in the lower left corner and select "Settings." From there, click "Delete account" and follow the prompts.

**I use Claude for iOS. Can I delete the account in the app?**
Yes, unless your account is one that needs support's help. Open the Claude app and tap "Settings." Look for the Account section and tap "Profile," then tap "Delete account." A final tap on "Delete" confirms the permanent deletion.

**How do I know whether I have to go through support?**
Check your account settings. Certain scenarios require contacting Anthropic's support team to delete the account, and the settings carry a note when that is the case for you.

**My email address is linked to more than one Claude account. What should I tell support?**
Tell the team which accounts you want deleted. When multiple accounts are associated with the same email address, the deletion request has to specify the accounts it covers.